A teammate reviewing a chess-coaching app on the Claude API is unimpressed: this round's patch alters a single setting, while last round's rewrote forty lines of prompt. Surely the small one cannot matter?

It can. In eval hill-climbing, where an app is changed and rescored against a fixed eval each round, the measure of a change is its effect on the score, and the length of the diff is no guide to that. One missing fact, a new tool or a different `effort` setting can be the entire fix. If the coach's explanations fail for a reason that a changed `effort` value resolves, that one-line patch is a complete fix at the root. The test for spending a round is whether the expected effect exceeds the noise floor, the eval's chance variation, since smaller effects are kept or reverted largely at random.